**Q: I've run trials for years, but I'm checking wording. Which regulations does the protocol template in Anthropic's clinical-trial-protocol skill cite for consent, and how firmly?**

Section 10.1.1, Informed Consent Process, of the NIH/FDA clinical protocol template in the anthropics/healthcare clinical-trial-protocol skill uses two different verbs. In obtaining and documenting informed consent, the investigator "must comply" with applicable regulatory requirements, and the examples given are 45 CFR Part 46, 21 CFR Part 50 and 21 CFR Part 56. The investigator "should adhere" to ICH GCP, the Good Clinical Practice guidance of the International Conference on Harmonisation. The three CFR parts are introduced with "e.g.", so they illustrate the applicable requirements and are not presented as a complete list.